**Worked example: gathering data for an organization overview with the Anthropic Python SDK**

An administrator wants one script that fetches five things: the organization's rate limits, its effective spend limits, activity summaries, user activity, and the usage and cost reports. All of the calls are beta methods under `client.beta.organization`, and all are GET requests. In the code, `client` is the SDK client, and each `*_params` name is a dictionary of keyword arguments for that call.

```python
org = client.beta.organization

rate_limits = org.rate_limits.list(**rate_params)
effective = org.spend_limits.effective.list(**effective_params)
summaries = org.analytics.summaries.list(**summary_params)
users = org.analytics.users.list(**user_params)
usage_buckets = org.analytics.usage_report.list(**usage_params)
cost_buckets = org.analytics.cost_report.list(**cost_params)
```

The first call hits /v1/organizations/rate_limits and leaves a `SyncPageCursor[BetaOrganizationRateLimit]` in `rate_limits`. The script could not modify these values through the same resource, since `list` is the only method that `organization.rate_limits` has.

Next, `effective` receives a `SyncPageCursor[BetaSpendSummary]` from /v1/organizations/spend_limits/effective.

Two activity calls follow. `summaries` holds a `SyncPageCursor[BetaAnalyticsSingleDayActivitySummary]` fetched from /v1/organizations/analytics/summaries, and `users` holds a `SyncPageCursor[BetaAnalyticsUserActivity]` fetched from /v1/organizations/analytics/users. This `users` resource sits under `analytics`; `client.beta.organization.users` is a different resource, whose `list` method returns `SyncPage[BetaOrganizationUser]`.

The last two lines return a different container. `usage_buckets` is a `SyncReportPageCursor[BetaAnalyticsUsageReportTimeBucket]` from /v1/organizations/analytics/usage_report, and `cost_buckets` is a `SyncReportPageCursor[BetaAnalyticsCostReportTimeBucket]` from /v1/organizations/analytics/cost_report. If the administrator annotates these variables, four take `SyncPageCursor` and two take `SyncReportPageCursor`.